An airline catering company runs two agents that share a meal-manifest tool. One agent sends the `code_execution_20260120` code execution tool, and the other sends `code_execution_20260521`. A developer wrote a helper that rewrites the tool definition's version string before every request so that the names match.

The helper can be deleted. In programmatic tool calling on the Claude API, the `allowed_callers` field says which contexts may call a tool, and it accepts `"code_execution_20260120"` and `"code_execution_20260521"` as interchangeable values. A request with either tool version satisfies a tool that lists either caller. One definition therefore serves both agents on a supported model such as `claude-opus-5-6`:

```json
"allowed_callers": ["code_execution_20260120"]
```

Listing `"code_execution_20260521"` there would work for both agents as well. Response handling needs no version switch either, because response blocks always tag the caller as `code_execution_20260120`, whichever version the request declared.